**The `channels` key in a Claude Code plugin manifest**

Each entry under `channels` in `.claude-plugin/plugin.json` binds a channel, which lets an outside system message a Claude Code session, to an MCP server. Its `server` value must match a key in `mcpServers`. Its `userConfig` has the same shape as the top-level `userConfig` key. Here the `telegram` server receives the bot token through `env`:

```json
{
  "name": "my-plugin",
  "mcpServers": {
    "telegram": {
      "command": "node",
      "args": ["${CLAUDE_PLUGIN_ROOT}/server.js"],
      "env": { "BOT_TOKEN": "${user_config.bot_token}" }
    }
  },
  "channels": [
    {
      "server": "telegram",
      "userConfig": {
        "bot_token": {
          "type": "string",
          "title": "Bot token",
          "description": "Telegram bot token",
          "sensitive": true
        }
      }
    }
  ]
}
```